Server-side fallback, the Claude API beta that retries refused requests on the models set through `fallbacks`, has limits with message threads and schemas. For a request on a message thread, the API might skip a fallback model; sending the full conversation without a thread lets you fall back to the skipped model. For a request with a schema, through structured outputs or strict tool use, certain cases get no fallback.